**Q: I always assumed Dispatch was a standard, fully released part of Claude Cowork. Wasn't it?**

It wasn't. Dispatch was offered as a limited beta feature, and it has been retired. While the beta ran, Dispatch let you message Claude from your phone and have Claude work on your computer.

Anyone who took part in that limited beta should know that Dispatch memory and Dispatch chats don't move unless the user chooses to move them. Instructions for keeping both, along with guidance on where to work next, are in the support article "What happened to Dispatch in Claude Cowork": https://support.claude.com/en/articles/13947068.